`com.anthropic.sdk.csharp*` is the OpenTelemetry source name that was tied to the tracing spans of the Anthropic C# SDK in `Anthropic.Foundry` 0.8.0, the Foundry package release of 2026-10-14. An application added this source to its tracer provider, and the SDK's spans were then delivered to it. The name is written with the trailing asterisk:

```
com.anthropic.sdk.csharp*
```